**Serializing access updates per plugin**

A sync job that updates who can use a plugin should queue its installation-setting writes so that only one is in flight for any given plugin. Staying under the write rate limit of the Claude Enterprise Plugins API does not remove this need, because the concurrency behavior is independent of rate limiting. If multiple writes for one plugin arrive together, some can come back as `503` carrying `x-should-retry: true`. Those are safe to resend after a second or two.